**MCP Logging: what to use instead**

The Logging feature of the Model Context Protocol (MCP), which carries structured log messages from servers to clients, carries a deprecation notice as of protocol version `2026-07-28`. The guidance splits by situation. A new implementation SHOULD NOT adopt Logging. An existing implementation SHOULD migrate away from it, to one of two targets: writing logs to `stderr` when it uses a stdio transport, or using OpenTelemetry when it needs structured observability.